The LSEG Connector from the Claude marketplace, which connects to London Stock Exchange Group's market data, lists several tools for bonds and fixed income. Its listing includes these five:

```
bond_price
bond_future_price
fixed_income_bond_reference
fixed_income_risk_analytics
yieldbook_scenario_calculation
```

Two of the names begin with `bond_`, two begin with `fixed_income_`, and one begins with `yieldbook_`.